Noor edits Liquid templates for a living and wants Claude Code to catch errors in them as it makes changes. Before she installs anything, her manager asks who maintains the tool.

The code intelligence plugin for Liquid is `liquid-lsp`. Like the other plugins of this kind, it connects Claude Code to a language server in terminal sessions; its binary is `shopify`, which comes from the Shopify CLI. Noor installs that first and then enters `/plugin install liquid-lsp@claude-plugins-official` at the Claude Code prompt.

On maintenance, Liquid is the exception. Shopify maintains `liquid-lsp`, and Anthropic's official marketplace lists it. Anthropic itself maintains the code intelligence plugins for C/C++, C#, Go, Java, Kotlin, Lua, PHP, Python, Ruby, Rust, Swift, and TypeScript and JavaScript.